Feature Dev is a plugin listed in the Claude marketplace at claude.com/marketplace/plugins/feature-dev. Its listing describes it as a "Comprehensive feature development workflow with specialized agents for codebase exploration, architecture design, and quality review." Each of those three areas has its own agent, and the plugin places them inside a guided process for building a new feature.